The workload identity federation rule for the Claude Security Plugin's GitHub Action includes a Subject pattern, found under Advanced match options, which is set to the repository's OIDC subject followed by a wildcard:

```text
<subject>:*
```

The Claude Console fills in the subject form without numeric IDs, so replace that value if the repository's form differs. Under Enable in workspaces, select only the workspace chosen for the job. The token lifetime stays at 10 minutes, and the scope is left as it is.